A woman who runs an online saree shop takes her customers' payments through Paytm. She already uses Claude and wonders whether it can see her shop's payment activity, so that she can ask about it directly.

The Claude marketplace has a listing for this purpose, called Paytm Payment Gateway, at claude.com/marketplace/plugins/paytm-for-business. Its tagline is "Make Claude your Paytm Payments assistant." It connects a Paytm merchant account to Claude and gives Claude access to that merchant's payment operations, which the listing describes as "intelligent access to your payment operations."

To start, she opens the listing's page, which has an "Add to Claude" button that opens in a new tab. The account that gets connected is her Paytm merchant account, the one through which the shop's payments run.